**Procurement just set us up with Claude Platform on AWS. Before I design around slow builds running in the background, what's supported there?**

Claude Platform on AWS offers async tools on the Messages API for 11 models. With async tools, your application answers the build's tool call with a running result, and Claude can call other tools or reply to the user until the outcome arrives. The supported models are:

- Claude Fable 5.2, 5.1 and 5
- Claude Opus 5.6, 5.5, 5 and 4.8
- Claude Sonnet 5.6, 5.5 and 5
- Claude Haiku 5.5

This is the Claude API's 14-model list without the three Claude Mythos models. Use this list, not one for Amazon Bedrock, since those platforms support different sets.